Developers who call Claude Managed Agents through the SDK or the `ant` CLI keep those tools when the service moves onto their own infrastructure. The reason is a shared API: Anthropic's hosted service and a customer-run server with its own database both serve it. Parity is not complete, because some features are limited to the hosted service, but most Managed Agents guidance carries over to this deployment, called self-hosted Managed Agents.